# Runbook: Ending a Linked Billing Connection

Linked billing is a beta feature that lets a Claude Console organization pay Anthropic directly for Claude usage in a third-party app. This runbook covers how such a link ends and what follows.

## A departure doesn't end the link

The link is owned by the organization, not by the person who approved it. One approval serves the whole organization, there is one link per app, and it keeps working after the approver leaves. Removing it takes a deliberate unlink.

## Three ways to unlink

| Route | Who acts | Email to Admin and Billing members |
|---|---|---|
| Linked platforms page in the Console | A user with the Admin or Billing role | Usually sent |
| Inside the app, if it offers the option | Your organization | Usually sent |
| From the app's side | The app's team | May not be sent |

## Procedure

1. Open Linked platforms in the Console. Each linked app appears there with its cost this month, and the same page is used for setting spend limits.
2. Unlink the app.
3. Confirm that it shows as Unlinked. That status appears no matter who ended the link, so the page is also the place to check when no email arrived.

## What to expect afterward

- New calls usually stop within about 10 seconds.
- Calls that were already running finish, and your organization is billed for them.
- Past usage stays visible in Usage and Billing.
- Linking the app again requires approving the connection.